While tidying her sidebar, Priyanka, a graduate student on Claude's Pro plan, deleted a batch of old literature-review chats. The summary of that month's activity then disappeared from the app, and she wants to know whether her downloaded data will contain it.

The summary was a Claude monthly recap, a review of topics and usage patterns on Free, Pro, Max, and Ultra plans. When a chat, session, or task that a recap used is deleted, the app hides that recap, and it isn't included in the Claude data export. One exception applies: in some cases such a recap can stay stored for longer, and it may appear in the export until it's removed. If Priyanka exports on the web or in Claude Desktop, she should expect the recap to be absent, though it could still turn up for that reason.